**I merged a new skill into our GitHub repo while a Claude Managed Agents session was already running. When does discovery actually happen?**

Discovery of skills from a GitHub repository happens at session start. Your running session was past that point when you merged, so start a new session to have discovery take place with the new skill in the repository.

Check the location while you're at it. Claude Managed Agents looks in the `.claude/skills` directory at the repository's root, so the merged skill should be there. Starting a new session is the normal per-run step: call `POST /v1/sessions` with your stored agent ID. There's no reason to call `agents.create()` again, since that is a one-time setup step.